# Model inventory memo: which earlier computer use version does each service need?

An engineering group found several services that control desktops through Claude's computer use tool and that predate the `computer_toolset_20260801` toolset. Before planning upgrades, it sorted them by tool version. Two earlier versions exist, both in beta, and each one needs its own beta header on every request. The beta Messages API reference documents the parameters of both.

**Group one: `computer_20251124`.** These services send `computer-use-2025-11-24`. The version pairs with Claude Fable 5.1, Claude Mythos 5.1, Claude Fable 5, Claude Mythos 5, Claude Opus 5, Claude Sonnet 5, Claude Opus 4.8, Claude Opus 4.7, Claude Opus 4.6, Claude Sonnet 4.6, and Claude Opus 4.5. Any service on Claude Opus 4.5 gets a flag, because that model is deprecated on Anthropic-operated platforms.

**Group two: `computer_20250124`.** These services send `computer-use-2025-01-24`. The matching models are Claude Sonnet 4.5, Claude Haiku 4.5, Claude Opus 4.1, Claude Sonnet 4, and Claude Opus 4. Four of the five are retired on Anthropic-operated platforms: Claude Sonnet 4.5, Claude Opus 4.1, Claude Sonnet 4, and Claude Opus 4. Partner-operated platforms set their own retirement schedules, so a service hosted on one of them has to be checked against that partner's schedule.

**Budget baseline.** Both groups carry the same published overhead. An earlier version adds 466–499 tokens to the system prompt and about 735 input tokens for each tool definition, a figure measured with `computer_20250124`. Those numbers describe only the two earlier versions. A service that moves to `computer_toolset_20260801` needs a new baseline, since the figures don't apply to the toolset.